**We rolled out Claude for Outlook during the public beta. I'm assuming general availability doesn't mean reinstalling or redoing admin consent. True?**

True. Anthropic's changelog entry on the general availability of Claude for Outlook says, "If you already use the add-in, you don't need to do anything." Installs, permissions and Microsoft admin consent all work as they did in beta. People who were already using the Claude add-in in their Outlook inbox and calendar had no action to take when it moved from public beta to general availability on all paid plans.